Before a Windows app built on the Zoom Meeting SDK can capture raw screen share frames, it needs two controllers from the meeting service and a delegate object to receive the frames. One controller handles sharing (`IMeetingShareController`) and the other handles recording (`IMeetingRecordingController`). Both must be non-null, or setup ends with the message "Failed to get controllers" and no `ZoomSDKShareRendererDelegate` gets created.

```cpp
g_shareController = meetingService->GetMeetingShareController();
g_recordController = meetingService->GetMeetingRecordingController();
// after the null check passes:
g_shareDelegate = new ZoomSDKShareRendererDelegate();
```

In the share capture example of the partner-built Zoom plugin (Anthropic's knowledge-work-plugins repository), this work belongs to `initializeShareCapture(IMeetingService* meetingService)`.